A wedding-planning company keeps separate Claude Console workspaces for its website, its internal tools and its mobile products. It is registering a new iPhone seating-chart app that calls Claude from the device, and the form asks which workspace to use.

The choice deserves a moment, for two reasons. In App Attest, the keyless method for iOS and macOS apps calling the Claude API, each app integration (the app's registration) belongs to exactly one workspace. It is selected from the **Workspace** dropdown menu at creation, it is billed for the app's usage, and it can't be changed later.

The second reason is a setting: App Attest doesn't work in a workspace with Anthropic Human Review turned off. The company checks that setting on its mobile workspace before selecting it. The app itself uses App Attest through the Claude for Foundation Models Swift package, in beta and requiring the OS 27 betas.